"Is this only good for adding commands, or can it carry other things too?" asks Mei, a data engineer deciding whether to package her team's customizations for Claude Code. So far she has looked at one small example, which greets the user.

That example answers her question. It is the Greet Command of the demo plugin in the Claude Agent SDK for Python repository, `anthropics/claude-agent-sdk-python`, stored at `examples/plugins/demo-plugin/commands/greet.md`. The command instructs Claude to tell the user that "plugins can be used to extend Claude Code with custom commands, agents, skills, and hooks."

According to the Greet Command, then, a plugin is a way of extending Claude Code, and custom commands are one of four named kinds of extension. The other three are agents, skills and hooks. The greeting that Mei read is an instance of the first kind, a custom command supplied by a plugin.